S3 Inventory reports in an Enterprise Frontier Safeguards (EFS, in beta) customer-owned storage bucket cover `slab/` and `media/` daily, and Amazon S3 writes them to `inventory/` within the same bucket. Another two reports track those prefixes under `safeguards-data/` and land in `safeguards-data/inventory/`. The setup file arranges all of this: its bucket policy allows Amazon S3 to deliver the reports, and one of its lifecycle rules expires them after 14 days.